In a Claude API request, `disable_parallel_tool_use: true` switches off parallel tool use, the behavior where Claude returns several tool calls in one response. The setting is a key of the `tool_choice` object and sits next to `type`. It is not a top-level request parameter like `model`, `max_tokens` or `tools`. A request that omits it keeps parallel tool use on, which is the default.

```json
{
  "tool_choice": {
    "type": "auto",
    "disable_parallel_tool_use": true
  }
}
```